CloudWatch logs from riv2025-long-horizon-coding-agent-demo, an archived Anthropic repository, depend on how the container starts Python. AWS Distro for OpenTelemetry (ADOT) captures Python `logging` output only when the process is wrapped, and an unwrapped start leaves CloudWatch empty. For that reason the Dockerfile CMD, after copying the prompts and scaffold template into the workspace, does not call `bedrock_entrypoint.py` directly. It uses this command, which begins with the `opentelemetry-instrument` wrapper:

```
opentelemetry-instrument python bedrock_entrypoint.py
```